**Revoke and replace: the step both stop procedures share**

Revoke-and-replace is the last step whether you follow the regular manual sandbox stop or the `Terminating`-pod procedure on self-hosted Claude Managed Agents. It covers each credential that the sandbox was able to read. The environment key of a worker that polls for work is one example. The server API key deserves particular attention, because code holding it can unpause agents.